Marta, a backend developer, closes her terminal at lunch and later picks the conversation up again with `claude --continue`. She expects her phone to show the session as before, but Claude Code prints:

```text
Previous session is unavailable — run /remote-control to start a new one
```

The message concerns Remote Control, the Claude Code feature that connects claude.ai/code or the Claude mobile app to a session running on her own machine. It means that Claude Code couldn't bring back the earlier Remote Control session and stopped there, instead of creating a new one by itself.

Marta can meet this message after resuming a conversation with `claude --resume` or `claude --continue`. It can also appear when Claude Code reconnects on its own after a disconnect. To reach the session from her phone again, she runs `/remote-control`.